**Q: I'm browsing anthropics/claude-cookbooks and found a "Desk Settlement Procedure (Live Calls)". What is it for?**

It is Section 9 of the policy manual of Acme Insurance, a made-up insurer. The manual sits in the system prompt of desk_agent, the eval behind the latency cookbook, in which a desk assistant handles auto claim tasks that an adjuster hands it. The procedure applies when an adjuster asks for a settlement figure on a first-party physical damage claim while the customer is on the line. Its last five steps finish the job: 9.6 covers the deductible, 9.7 towing and rental, 9.8 the amounts, 9.9 the fraud score and 9.10 the verdict. Every person, shop, claim and policy in the eval's data is invented.